"Initial key" is the label carried by the registration key that is minted automatically when a self-hosted Claude Code runner pool is created. Registration keys are what runners present in order to join a pool. In the Compliance API activity feed, whichever label a registration key was minted with appears on the `claude_code_runner_pool_secret_minted` activity, in the optional `label` field.